Keeping employees from slipping back into old behaviors takes more than training on new tools. Organizations have to explain clearly how agents improve outcomes and the experience of work, upskill their people and reward participation, changing human behavior in step with agent deployment. Unifying the IT estate is not enough either: the workforce must be unified too, "generating buy-in and enthusiasm rather than skepticism and reluctance." Deloitte set out these conditions for successful enterprise AI programs in the 2026 State of AI Agents report from Anthropic.